A home-renovation estimator is being scoped on Google Cloud. It should reuse a long price list across calls, point to the passages it relies on, return answers in a fixed shape, look things up online and remember earlier jobs. The developer assumes half of this must be built from scratch.

Claude Models on Google Cloud (Google managed) supports features for each item: prompt caching, citations, structured outputs, the web search tool and the memory tool. It also supports the Messages API, thinking and tool use, which includes the Bash, browser use, computer use and text editor tools.

Two features come with conditions. Resumable Messages is in beta, and fast mode works on supported models. The list isn't exhaustive: the features overview names every feature, and each feature's own page shows whether this offering supports it. Web fetch and code execution, for instance, aren't supported here.